No rejection, no entry in the event list and no change of state: in Claude Managed Agents, that combination is the expected result of trying to stop a session whose threads are all paused at the budget cap. The platform takes the event, because it belongs to the settle events allowed during the pause, and then disregards it. A cancel button wired to `GET /v1/sessions/{id}/events` for confirmation will find nothing there, since this `user.interrupt` is never recorded.